A battery company hires an outside chemist to help develop a new electrode coating it may patent. Its patent counsel knows the chemist uses AI tools to generate candidate ideas and asks what the consulting agreement should say about that.

The `ip-clause-review` skill in the `ip-legal` plugin of Anthropic's claude-for-legal repository states that a patent filed with incorrect inventorship is unenforceable. It also says that when a consultant's AI tools contribute to an inventive concept, the inventorship question is unsettled and the patent is at risk.

For any agreement with patent assignment provisions covering potentially patentable work product, the skill has Claude check for an AI-use representation, a process for determining inventorship where AI contributed, and a disclosure obligation about AI use in the inventive process. If they are absent, Claude flags it and recommends: "Add an AI-use representation and inventorship protocol." The lawyer reviews that draft finding and decides.